**Which Helm commands bring back the old release, and in what order?**

*I've stopped the dispatcher, sandboxes and servers of our self-hosted Claude Managed Agents cluster. Do I use one chart or two?*

Two, starting with the server chart. Run this from the top directory of the old release's archive:

```bash
helm upgrade cma-server kubernetes/server/chart --namespace cma-server -f cma-server-values.yaml --wait
```

Only after Helm reports success do you deploy the sandbox chart. It runs once per environment, each time with that environment's Helm release name, namespace and sandbox values file:

```bash
helm upgrade cma kubernetes/chart --namespace cma -f cma-values.yaml --wait
```

Autoscaled setups have a catch: the usual `helm upgrade` leaves stopped servers stopped, so starting them takes separate steps.